**Preventing inline shell in Claude Code skills and custom commands**

Skills and custom commands in Claude Code can run inline shell, and one setting stops them from doing it. An individual can write that setting in user or local settings, a team can write it in project settings, and an organization can deploy it in managed settings. The key to add in any of these cases is `disableSkillShellExecution`.